Approval-gate hooks in Claude Code are scripts that run before Claude acts and can allow, ask, or block. They are not specific to deployment, because hooks run wherever Claude acts. A release gate is the clearest example, but the same mechanism works earlier in the development cycle. During build, a hook can block edits to migrations and infrastructure when no change ticket exists. During testing, a hook can stop the agent from editing test files while it works on a fix task.